Adaptive thinking is the thinking mode of Claude Opus 5 (`claude-opus-5`). It lets the model decide how much to think, and the effort parameter steers that decision. On the Claude API, effort defaults to `high` for Claude Opus 5. Extended thinking is a different mode, found on earlier models, in which the budget is set manually through `budget_tokens`.